`claude-opus-5-6` is priced at $4 per 1M input tokens on the Claude API. Dividing $4 by one million gives $0.000004 for a single token, so `0.000004` is the multiplier that converts a token count into dollars of input cost for this model. A prompt of 500,000 tokens therefore comes to $2. In the TypeScript SDK, the count is the `input_tokens` value that `client.messages.countTokens` returns:

```typescript
const countResponse = await client.messages.countTokens({
  model: "claude-opus-5-6",
  messages: messages,
  system: system,
});

const estimatedInputCost = countResponse.input_tokens * 0.000004; // $4/1M tokens
```